**Why a CA can outlast the token that added it**

A certificate authority (CA) registered on a Claude Enterprise MCP tunnel stays listed after the setup token that added it has been revoked. To confirm that only expected CAs remain, the engineer prints the fingerprints from the installs and an Owner matches them against **Certificates** on the tunnel's page in claude.ai. This comparison is repeated for every setup token. The revocation itself is also an Owner's task, and it happens on that page under **Setup tokens**.